In the Claude for Manufacturing plugin, the `supplier-quote-request` skill has Claude check a part's revision in four places. The first is the drawing file itself, read from its title block. The second is the document library, using M365 metadata or the library's own record. The third is the item master in the ERP (enterprise resource planning) system. The fourth is the revision that current demand was ordered against, which is found on open purchase orders and sales orders.